After chatting with her agent in a terminal, the maker of a garden-design assistant wants to open the same session in the console on her own server. A coding agent runs her setup, and its shell forgets every variable as soon as a command ends.

On the Docker Compose stack of self-hosted Claude Managed Agents, trying the console uses the setting `COMPOSE_FILE=docker-compose.yml:docker-compose.oidc.yml`. Because this shell keeps nothing between commands, the setting goes in front of each `docker compose` command from the console step on. The `env -u` prefix, which keeps the shell's Anthropic variables from reaching the server, stays too:

```bash
COMPOSE_FILE=docker-compose.yml:docker-compose.oidc.yml \
  env -u ANTHROPIC_BASE_URL -u ANTHROPIC_API_KEY -u ANTHROPIC_AUTH_TOKEN \
  docker compose logs -f cma-server
```

A coding agent should do the console step only when the person asks for it, as she has.